Noor, a freelance developer, has a dozen routines she repeats across a large client project: releases, migrations, reviews before pull requests and more. She has packaged only two for Claude Code, fearing that a dozen sets of instructions would crowd out the code Claude needs to work on.

The worry does not apply to Claude Code skills. A skill is a folder with a `SKILL.md` file containing a name, a description that triggers it, and the procedure. Until a skill is needed, only its description loads into context, the material Claude holds while working. With twelve skills, Claude carries twelve descriptions, and a full procedure comes in only when its skill is needed. There is little cost to packaging every repeated procedure, so Noor can turn the remaining ten routines into skills as well.